**"Multiagent: watch a curriculum team work in real time" (Claude Cookbook, July 2026)**

"Multiagent: watch a curriculum team work in real time" is a Claude Cookbook recipe for Claude Managed Agents, written by CJ Avilla. It demonstrates four capabilities:

- streaming a coordinator agent and its subagents live with per-thread event deltas
- seeding a session with `initial_events`
- setting model effort separately for each agent
- updating agents without the version round trip

It is listed under Claude Managed Agents and Observability.